A sales lead at a small print shop has carefully recorded which rep looks after each customer and where each lead came from. He worries that automated logging will overwrite those entries.

With the `crm-autopilot` skill from Anthropic's Small Business plugin, those entries are off limits. The skill's reference file, `hubspot-fields.md`, allows it to write only four properties on a HubSpot contact:

- `email`
- `firstname`
- `lastname`
- `company`

The instruction for everything else is "Do not write any other contact properties." Three fields are singled out: owner, lifecycle stage and lead source. The file describes them as user-managed fields and tells the skill never to overwrite them. The rep assignments and lead origins that the sales lead entered therefore remain his to change, while the skill confines its contact writes to the address, the two name fields and the company.